# "Spend Less" Can Mean Three Things: Choosing a Path in the `/claude-api` Skill

A request to spend less on a Claude-powered app should be sorted before any work starts, because each reading leads somewhere different.

**The app should be cheaper, and there is no eval.** Use the skill's cost-optimization checklist, which is written for that case.

**The improvement loop should not overspend.** That is a ceiling on a hillclimb, the loop that edits the app and rescores it against a fixed eval. A ceiling limits the loop's own spending and leaves the goal as it was.

**The app should be cheaper, and an eval exists.** Cost becomes the goal of `/claude-api hillclimb`. Inside the loop, the skill's cost hillclimb guide applies in place of the no-eval checklist. The goal can be recorded in `_state.json` like this:

```json
"goal": {"target": "cost_usd", "direction": "lower", "hold": ["accuracy"]}
```

This third path narrows the loop to a set order of levers:

1. Caching health
2. Prompt audit
3. A model × effort staircase walk
4. A prompt climb on the frozen model
5. A down-left re-probe
6. A registered joint confirm

It also brings adoption gates that are registered in advance and stopping rules specific to cost.

Settle scope before planning rounds. For a cost goal, as for a latency goal, the biggest levers are usually the choice of model and API parameters such as `effort`, `max_tokens` and caching. Each one should be explicitly in or out. A team that says only "tune the prompt" has left open whether the model may change, and step 3 of the order involves exactly that question.